Someone who wants searches in Claude to include real-time social media data can find a plugin built for that purpose in the Claude marketplace on claude.com. The plugin is called LunarCrush. Installation goes through the link labeled "Add to Claude" on its marketplace listing.